Choosing a Claude model that can reason through a problem before replying leaves options in five families. Opus offers `claude-opus-5-6`, `claude-opus-5-5`, `claude-opus-5`, `claude-opus-4-8`, `claude-opus-4-7`, `claude-opus-4-6`, and `claude-opus-4-5-20251101`. Sonnet offers `claude-sonnet-5-6`, `claude-sonnet-5-5`, `claude-sonnet-5`, and `claude-sonnet-4-6`. Haiku has `claude-haiku-5-5` and `claude-haiku-4-5-20251001`. Fable has `claude-fable-5-2`, `claude-fable-5-1`, and `claude-fable-5`. Mythos has `claude-mythos-5-2`, `claude-mythos-5-1`, `claude-mythos-5`, and `claude-mythos-preview`. All of them support the Claude Platform feature named thinking.